**There's a lot of material in the Zoom plugin's REST API skill. If I only have time for the essentials, what does it consider most important?**

The `build-zoom-rest-api-app` skill names three most critical topics. API architecture is the foundation, meant to be read before making any API call. It covers base URLs and regional endpoints, the rules for the `me` keyword, Meeting ID versus UUID double-encoding, ISO 8601 time formats in UTC versus local time, and download URL authentication. Rate limiting comes second, as the most common production issue. Third is the meeting lifecycle, the most common task: complete CRUD (create, read, update, delete) with webhook integration, which the skill calls the pattern most developers need first.